A tabletop role-playing companion written in Go does three jobs: it narrates scenes, plots long campaigns, and names tavern keepers by the hundred. Its maker wants the strongest possible model for the plotting, something cheaper for the names, and a sensible standard choice for narration.

The Claude API Go SDK takes each model as a plain string id in the `Model` field of `anthropic.MessageNewParams`, and four current ids cover these needs:

- `"claude-opus-5-6"` is Claude Opus 5.6, the recommended default when nothing else has been specified. It suits the narration.
- `"claude-fable-5-2"` is Fable, the most powerful model, which matches the campaign plotting.
- `"claude-sonnet-5-6"` and `"claude-haiku-5-5"` are the cheaper tiers of the current generation. Either one is a candidate for the name generator.

Each job then sets its own line, such as `Model: "claude-fable-5-2"` for plotting or `Model: "claude-haiku-5-5"` for names.